To see whether a different setting makes quiz generation quicker, a developer of a pub-trivia app keeps overwriting values in the configuration that the app normally uses for its Claude API calls. After several trials, it is unclear which values were experiments.

A ground rule of the `/claude-api latency-optimize` workflow, part of the claude-api skill, prevents this mix-up: settings that are only being measured belong in a test runner or behind a flag. The trivia developer moves the trial values there, which leaves the regular configuration as the current setup to time against within the same run. An edit is also only a proposal until it has been measured. It becomes a win once the measurement shows a shorter wait and the project's eval shows that quality held.